A game studio's tools programmer has a review app where artists present their work, but the window for the presenter's screen stays blank. His code asks the presenting participant's user object for the thing to display.

That is the mistake the Zoom plugin's Windows Video SDK screen share guide singles out: it lists `user->GetShareCanvas()` as the cause of a share not being visible, because the user object does not give access to the active share stream. Its key takeaway is to always get the share canvas from the `IZoomVideoSDKShareAction*` passed to the `onUserShareStatusChanged` callback, and never from the user object.

```cpp
// CORRECT
void onUserShareStatusChanged(..., IZoomVideoSDKShareAction* pShareAction) {
    pShareAction->getShareCanvas()->subscribeWithView(...);
}

// WRONG
user->GetShareCanvas()->subscribeWithView(...);
```

Moving the subscription into the callback and using `pShareAction` is the fix for his blank window.